Months of sessions on a drone-mapping toolkit lie behind a small surveying team, and one engineer has started rereading them to write up lessons by hand for the agent's new notes location.

Claude Fable 5 can do that review itself. The notes location is a memory system, which can be as simple as a Markdown file, and the model performs particularly well when it can reference lessons from previous runs. To bootstrap it from existing history, send a prompt like this, replacing `[X]` with the place where notes are kept:

```text
Reflect on the previous sessions we've had together. Use subagents to identify core themes and lessons, and store them in [X]. Make sure you know to reference [X] for future use.
```

The prompt hands the search for themes to subagents, stores what they find, and directs the model to consult the store in later work.